**Q: What written record does the code-modernization plugin leave after rewriting a module?**

Step 4 of the `modernize-transform` command has Claude write `modernized/$system/$module/TRANSFORMATION_NOTES.md`, where `$system` is the legacy system and `$module` is the rewritten module. The file holds:

- a mapping table, per behavior, from legacy file:lines to target file:lines;
- deliberate deviations, with their rationale;
- what was not migrated (dead code, unreachable branches) and why;
- the canary result, which records how many tests failed when the new code was temporarily broken on purpose;
- the executed-case count, which is the number of equivalence cases that ran;
- follow-ups for the next dependent module.